Access Transparency, which records Anthropic personnel's views of covered content, can turn on when a customer-managed encryption key (CMEK) is attached. The first matching case sets the scope:

1. **Offering Enterprise Frontier Safeguards to customers** (the organization carrying that customer traffic): it turns on one workspace at a time, and attaching a key doesn't turn it on organization-wide.
2. **Claude Platform, Claude Platform on AWS, or Claude Models on Google Cloud (Anthropic managed):** it turns on only for the workspace that receives the key.
3. **Claude Enterprise:** it turns on for the entire organization, but content in claude.ai isn't covered.